A runbook at a wildlife-tour operator has a blank section titled "create the Google Cloud Storage bucket", and a developer must fill it with commands a colleague can paste. The bucket is for customer-owned storage, part of Enterprise Frontier Safeguards (beta) on Claude Platform. Everything runs in the folder holding `customer-bucket-setup-gcs.tf`, the Terraform file downloaded from the Claude Console:

```bash
gcloud auth login
gcloud auth application-default login
gcloud services enable storage.googleapis.com --project acme-claude-storage
gcloud services enable cloudkms.googleapis.com --project acme-claude-storage
gcloud services enable iam.googleapis.com --project acme-claude-storage

terraform init
terraform apply \
  -var "project_id=acme-claude-storage" \
  -var "project_number=123456789012" \
  -var "organization_id=8a3f2c1e-5b7d-4e9a-a1c6-2f4e8d0b7c35" \
  -var "bucket_name=acme-claude-retention" \
  -var "region=us-east5"
```

Two logins come first, then three services are enabled, then Terraform initializes and applies with five variables. The values shown are samples; the Claude Console dialog gives both `terraform` commands with the operator's own. On the first apply, the colleague answers `yes` only to `Plan: 42 to add, 0 to change, 0 to destroy.`